**Which differences between turns are allowed?**

Two neighbouring requests in a Claude API chat will never be identical, because the second one carries a turn that the first did not have. That tail is harmless. What matters for the prompt cache is the stretch both requests share: tools, system prompt and all earlier messages must match to the byte. If turn 8 resends turn 3 with different whitespace, the overlap is broken and caching is lost from that point on. Debugging therefore asks whether the earlier prompt is still an exact prefix of the later one.